# Comparing the three tiers of the Earnings Reviewer template

The Earnings Reviewer managed-agent template, part of Anthropic's `anthropics/financial-services` repository, classes transcripts and press releases as untrusted. Its design is three-tier isolation. The tiers differ in whether they handle untrusted documents, which tools they hold, and which connectors they can reach.

| Tier | Handles untrusted documents | Tools | Connectors |
|---|---|---|---|
| `transcript-reader` | Yes | `Read`, `Grep` only | None |
| `model-updater` / Orchestrator | No | `Read`, `Grep`, `Glob`, `Agent` | FactSet, Daloopa (read-only) |
| `note-writer` | No | `Read`, `Write`, `Edit` | None |

**Exposure.** Only `transcript-reader` comes into contact with untrusted documents. What it returns is JSON that is capped in length and validated against a schema. Neither of the other tiers touches the untrusted material.

**Tools.** `Read` is the one tool common to all three tiers. `Grep` is shared by `transcript-reader` and the `model-updater` / Orchestrator tier, while `Glob` and `Agent` appear only in the latter. `Write` and `Edit` are listed for `note-writer` alone, which the template labels the Write-holder.

**Connectors.** FactSet and Daloopa are attached to the `model-updater` / Orchestrator tier, in read-only form. The other two tiers have no connectors.

Read row by row, the table assigns three capabilities to three different tiers: contact with untrusted documents goes to `transcript-reader`, connector access goes to `model-updater` / Orchestrator, and the `Write` and `Edit` tools go to `note-writer`. No tier combines two of them.